"It works when I launch it from my terminal, but it dies as a service." Tomasz, a systems administrator at a game studio, has copied the same command into a systemd unit, and now the process quits almost immediately.

Tomasz is deploying a runner for a Claude Code self-hosted environment, the public beta feature on Team and Enterprise plans that runs cloud sessions inside a company's own network. When a runner starts by hand and fails under a supervisor (the tool that launches and restarts it), the thing to examine is what the service's environment can reach. He should compare four things between the two launches: the user, the home directory, the `PATH`, and the memory limit.

Two options have specific needs. Both `--configure-git` and the Anthropic git proxy require git on the `PATH` and a writable `~/.gitconfig`, so he should confirm both for the service's user.